Replies from a garden-design chatbot sometimes ignore reasoning that Claude did two turns earlier, yet no request fails and the message history is untouched. The affected chats all passed through the app's budget tier, which sends turns to a cheaper Claude model.

This is `model_binding_mismatch`, from preserved thinking's model check. Each `thinking` block's `signature` records the model that produced it. On replay, the API first asks whether the current model reads blocks from that producer. A downgrade, a cheaper-model route or a fallback can land on a model that can't, and that block is then dropped rather than rejected, since the model check has no error setting.

Don't search for a `pattern` value or a header describing the break: `model_binding_mismatch` comes with neither. The cause is the routing decision, not an edit to the conversation.